Before moving Claude Admin API calls off the beta namespace, check the installed client version. The change shipped in Python SDK 1.10.0, TypeScript SDK 0.130.0, and Go SDK 1.77.0, along with C# SDK 12.52.0, Java SDK 2.67.0, PHP SDK 0.53.0, and Ruby SDK 1.75.0. On the command line, it came with version 1.37.0 of the `ant` CLI. Those releases expose the methods under `client.organization` in code and `ant organization` in the terminal.